After recording a test session, a QA tester at a tutoring startup has a file called `video.yuv` and wants to watch it to confirm the capture worked. The file holds raw YUV frames (brightness and color planes) written from the Zoom Video SDK, and such files have no headers. Nothing inside them states the frame size or pixel layout, so he has to specify the format explicitly. The raw video capture example for Windows in the partner-built Zoom plugin (anthropics/knowledge-work-plugins) gives the FFplay command for a 1280×720 recording:

```cmd
ffplay -video_size 1280x720 -pixel_format yuv420p -f rawvideo video.yuv
```

Here `-video_size` supplies the frame dimensions, which must match the captured frames, `-pixel_format yuv420p` names the I420 planar layout, and `-f rawvideo` says the input has no container.